Which monthly cap governs a live app after the customer skips entering an amount at approval? It is the cap that the customer previously saved for that app, or the customer's default cap when no earlier one exists. Before the app is live, other cap rules apply instead. The skip option on the approval page for Linked billing (beta, Claude API) is called **Continue without a limit**, and choosing it saves no new cap while leaving existing limits in place.